**Managed Agents prompt versioning and rollback tutorial: the evaluation method**

The Claude Cookbook tutorial on Managed Agents prompt versioning and rollback, published April 7, 2026, scores a prompt version against a labelled test set. The set holds 20 support tickets, five for each of 4 teams: `api-platform`, `auth`, `billing` and `dashboard`. Every ticket runs in its own Claude Managed Agents session pinned to the version under test, and the predicted team is compared with the label to give per-team accuracy. Running the same evaluation for v1 and v2 makes the two prompts comparable and reveals a regression in any team.